Sofia wrote a homemade webhook layer so her MCP server can ping clients when new support tickets arrive. Each client she connects needs custom glue for signing up and stopping, and she would like a standard everyone shares.

Standardizing this is the job of the MCP Tasks and Events Working Group. One of the criteria by which the group measures success is an accepted SEP that defines the trigger/callback mechanism together with its subscription lifecycle. The group's mission describes that mechanism as webhooks or something similar, letting servers push notifications when new data is available, with ordering guarantees that hold across all transports. Delivery semantics and event ordering are also in its specification scope. Sofia can look at SEP-3415, the Events Extension, which the group lists as Final. General-purpose pub/sub infrastructure beyond what MCP requires stays out of scope.